**Q: Deployment options for the Claude Enterprise MCP tunnel stack? We have a cluster and a few spare Linux boxes.**

Either environment works. The stack, a few containers from Anthropic's published images that connect your private Model Context Protocol (MCP) servers to claude.ai, has two setup paths:

- **Helm** deploys it on Kubernetes.
- **Docker Compose** deploys it on a Linux host.

Pick the path that matches where you want the stack to run. Each one ends with a working tunnel from your network and a connector that you've tested. In both cases, an Owner first creates the tunnel and its tokens under **Organization settings > Tunnels** in claude.ai, and the stack needs outbound connections to Anthropic.